**Why `ToolError` is the right way to report a tool failure**

`raise ToolError("...")` does two things in version 2 of the MCP (Model Context Protocol) Python SDK. It sends the tool's error message to Claude, and it sets `isError`, the result field that marks a failed call, to true. The alternatives each do only one. Returning the message leaves `isError` unset to true, and raising an ordinary Python exception such as `ValueError` omits the message.

```python
raise ToolError(
    "The booking API isn't responding. "
    "Tell the staff member to try again later."
)
```